**The response to a Messages API vision request**

A vision response from the Claude Messages API is a standard message with `"type": "message"` and `"role": "assistant"`. Claude's description of the image arrives in a `text` content block. In Anthropic's example, `claude-opus-5-6` received one image plus the question "What is in the above image?" and described a sunset illustration. The response had a `stop_reason` of `end_turn` and this usage:

```json
"usage": {
  "input_tokens": 1030,
  "output_tokens": 350
}
```